An attorney is running three workplace inquiries at once and cannot find where a memo draft was saved. He also wants to know whether Claude drew on either of the other two files while drafting it.

He uses the employment-legal plugin from Anthropic's claude-for-legal repository with matter workspaces enabled, a setting that organizes work by matter. In that configuration, the plugin's internal-investigation skill has Claude load the active matter's `matter.md` for matter-specific context and overrides. Outputs go to the matter folder:

```
~/.claude/plugins/config/claude-for-legal/employment-legal/matters/<matter-slug>/
```

That folder is where he should look, with the active matter's slug filled in.

On his second question, the skill tells Claude never to read another matter's files unless `Cross-matter context` is `on`. These instructions apply only when workspaces are enabled; when they are disabled, the default for in-house users, Claude uses practice-level context.